**Where the Claude Science desktop app keeps projects**

The Claude Science desktop app keeps your work on the computer where it's installed, and it does so by design. Each computer therefore starts with its own projects. Projects created on another computer don't appear, but they are still on that other computer. The standalone app has closed and Claude Science is now in Claude, where saved work can be added at claude.ai/move-claude-science.